**Four canva-creator failures compared**

The gotchas file for canva-creator, a skill in Anthropic's Small Business plugin (repository anthropics/knowledge-work-plugins), records failure modes that occur when Claude builds a social campaign with Canva and HubSpot. Four of them differ in what triggers them and in how they show up.

| Failure | Trigger | How it shows up |
|---|---|---|
| Sequential generation | Claude generates, waits for and shows one design before starting the next. | The owner watches 8 designs trickle in over 10 minutes in the file's illustration. |
| Guessed brand template | Claude picks a template by name for a Canva Pro or Teams user and picks wrongly. | Designs have the wrong colors and fonts, and the owner must redo them manually in Canva. |
| Caption voice drift | Claude drafts 12–20 captions in a single pass. | Later captions become generic marketing copy, and owners notice immediately. |
| Past schedule date | A calendar built on an earlier date is staged only later. | HubSpot returns a validation error, a 400 in the file's example. |

The schedule failure is an API rejection. The gotchas file states that HubSpot refuses posts whose `scheduledAt` field, the time set for posting, lies in the past.

The template and caption failures show up in the finished work. The file ties the template problem to the fact that Pro and Teams users have no brand-template API access. With voice drift, the early captions do follow the voice markers in the owner's brief, and the tone slips further down the calendar.

Sequential generation costs the owner time. The skill's remedy is parallel work: Claude fires the whole current batch together, polls the jobs concurrently, exports each design after all have completed, checks them visually, and presents them last.